A small agency runs a slogan generator written years ago on Python 3.9. One path uses the old text completion call, and another passes a sampling temperature on Messages calls to vary the output. The maintainer wants to know whether bumping the Anthropic package to its first major version is safe.

It is not a drop-in change for this code. Version 1.0 of the Anthropic Python SDK, released August 20, 2026, requires Python 3.10 or later, so the runtime has to be upgraded first.

The release also removes long-deprecated surface. The legacy Text Completions API is gone from the SDK. Messages methods no longer have the `temperature`, `top_p`, and `top_k` parameters, so those arguments must come out. The tool runner's client-side `compaction_control` is removed as well. Searching the codebase for each of these is a good first step, and the SDK's v1 migration guide lists every change with before-and-after snippets.